Pattern matching in a Claude API web tool's domain list is limited to the part of an entry that follows the domain. These two entries pass validation:

```json
{
  "type": "web_search_20250305",
  "name": "web_search",
  "allowed_domains": ["example.com/*", "example.com/*/articles"]
}
```

Moving the `*` into the domain, as `ex*.com` or `*.example.com` does, makes the format invalid, and the API answers with a 400 `invalid_request_error` when the request is made. The wildcard rule applies to `blocked_domains` as well as `allowed_domains`.